Slang, a script font, a stretched or pixelated logo, an unapproved gradient or color, or a mention of a competitor would each break the sample brand rules of Acme Corporation, a made-up company. The same rules require a professional tone, consistent formatting, only approved fonts, brand colors without variation, and the logo on the first page or slide. These five requirements and five bans make up the Quick Reference Card in the REFERENCE.md file of the applying-brand-guidelines custom skill in Anthropic's claude-cookbooks GitHub repository.